**`thinking_mismatch_allowed`**

A `thinking_mismatch_allowed` entry in a Claude API response names a thinking block that failed the prefix check but still reached Claude. The prefix check tests whether the content before a block changed after it was produced. Each such block gets its own entry in `input_transformations`, the array added by the `thinking-binding-controls-2026-08-01` beta header. This case can arise with `prefix_mismatch_behavior` unset on Claude Fable 5.1, Claude Opus 5.5, Claude Sonnet 5.5, and Claude Haiku 5.5.

```json
{
  "input_transformations": [
    {
      "type": "thinking_mismatch_allowed",
      "path": "messages.1.content.0",
      "reason": "prefix_binding_mismatch"
    }
  ]
}
```